**Q: I assumed manual restarts with `r` were free. My Claude Code workflow then reported `agent abandoned after 6 attempts`. What's the real limit?**

Manual restarts count. An agent in a dynamic workflow restarts at most five times, and that total includes any restart you request with `r` as well as the automatic ones that follow a stall (output not arriving for long enough). If the sixth attempt stalls too, the script's `agent()` call fails. The start of the error tells you why. `agent abandoned after 6 attempts` means the attempts didn't all end the same way, and the error lists how they ended in order. Ask Claude to relaunch the workflow to try again.